To find out which Zoom Meeting Web SDK release a project has installed, run `npm list @zoom/meetingsdk`. Moving to the newest release is done with `npm update @zoom/meetingsdk`, and a particular release is installed by adding its number after an `@`:

```bash
npm install @zoom/meetingsdk@2.18.0
```

Here 2.18.0 is only an example version. These npm steps are the Web SDK upgrade procedure in the SDK Upgrade Guide, which ships with the partner-built Zoom plugin for Claude in the anthropics/knowledge-work-plugins repository.